A paralegal who will be checking the legal citations in his team's drafts wants to know how far they can be trusted before the first contract review goes through the new plugin.

With the privacy-legal plugin in Anthropic's claude-for-legal repository, that depends on whether a research tool is connected. At the end of setup, the cold-start-interview skill tells Claude to prompt the user to connect one before the first review of a DPA (data processing agreement) or the first PIA (privacy impact assessment). Without a research tool, the plugin flags every citation as unverified. With one, it verifies citations against a current database.

How to connect depends on where the plugin runs:

- In Cowork, the tool is connected under Settings → Connectors.
- In Claude Code, the user authorizes it when a skill prompts for it.